**Why terminal users see no plugin suggestions yet**

Suppose a team has added matching signals to its plugins, yet nobody using Claude Code in the terminal is prompted to install them. One cause to check is that only half of the setup is finished. Writing `relevance` entries in `marketplace.json`, which tell Claude Code when a plugin suits a session, is the marketplace operator's job. Terminal users still get nothing from that marketplace until a second person acts. That person is the administrator, and the missing step is allowlisting the marketplace in managed settings.